Interns at a farmers' cooperative spend afternoons reading rainfall graphs out of scanned newsletters and typing handwritten seed order slips into a spreadsheet. The cooperative's one developer wonders whether Claude could do the first pass.

Both jobs suit Claude's vision, which takes images as input and can be used for tasks such as interpreting charts and extracting content from forms. Each scan goes to the Messages API as an `image` content block, preferably placed before the instruction text. Vision is available on every Claude model.

For technique, the Claude cookbook's multimodal recipe collects tips and best practices for these tasks: https://platform.claude.com/cookbook/multimodal-getting-started-with-vision. Example API calls involving images are in the Messages API reference.

Scans should be clear and their text legible, and the interns should review the results, since Claude's image interpretations can contain mistakes on low-quality or rotated images.